An application that uses extended thinking on the Claude API but has no use for the thinking text can stream faster by leaving that text out. The response then holds thinking blocks with an empty `thinking` field and an intact `signature`, which keeps continuity across turns. Dropping the text saves no money, because billing stays the same. The setting that produces this behavior is the `display` field, available since March 16, 2026 and set as follows:

```
thinking.display: "omitted"
```